A travel-booking assistant stores its Claude workspace data in the company's own bucket, and the workspace has the company's own key attached. A developer drawing up a map of what protects what labels every object in the bucket with that attached key.

The label is wrong for two data types. On Claude Platform, a workspace with both customer-owned storage and a customer-managed key (CMEK) has two keys: the customer-managed key, attached to the workspace, and the bucket's key, created with the bucket. Transcripts and Safety Cases are encrypted by the bucket's key only. The customer-managed key doesn't encrypt them in the bucket.

Sealed Safety Data is handled differently: it is encrypted under the customer-managed key first and then under the bucket's key. The corrected map lists the bucket's key alone for Transcripts and Safety Cases, and both keys for Sealed Safety Data.